A service that creates a user profile on Claude Platform on AWS and then requests an enrollment URL for it makes two calls, `POST /v1/user_profiles` and `POST /v1/user_profiles/{id}/enrollment_url`. IAM permits them separately, through `CreateUserProfile` and `CreateUserProfileEnrollmentUrl`. Other operations have their own `aws-external-anthropic` actions: listing (`GET /v1/user_profiles`) is `ListUserProfiles`, while reading, updating and deleting at `/v1/user_profiles/{id}` with `GET`, `POST` and `DELETE` are `GetUserProfile`, `UpdateUserProfile` and `DeleteUserProfile`. CloudTrail's event type for all six is Data.